**Q: A colleague told me Claude Code stops for approval on every single command. Is that how it works? And if it doesn't ask, what keeps it from force-pushing over someone's branch?**

Your colleague's description doesn't match the default. New Claude Code sessions in the terminal and in VS Code start in auto mode, which lets commands run without you approving each one.

Auto mode already blocks dramatic actions, such as a production deploy or a force push over someone's work. Its classifier is a non-deterministic control, though, meaning it rests on judgment rather than on a fixed rule you configured. For a project-specific limit on what Claude Code can touch that must hold every time, use a deny rule or a managed setting.